An infrastructure administrator routes sandboxed traffic through a proxy that his team runs itself. A colleague's code grants individual commands extra hosts, the calls return without complaint, and the extra hosts make no difference.

This is the expected behaviour of Anthropic Sandbox Runtime (srt). No per-command network allow list applies while `network.httpProxyPort` names an external proxy. Such lists are matched through an id carried in the proxy username, and the wrap gives an external proxy no username, so no connection carries an id.

The call to `registerCommandNetworkLists` still succeeds, which is why nothing looked wrong. It says so in one line under `SRT_DEBUG`, which is where the administrator can confirm the situation. Every connection is decided as if no list existed for as long as `network.httpProxyPort` points at that external proxy.